**I haven't run my newest variant yet, but I'd like the hillclimb state file ready. Can the test cases go in with no results?**

The `results` key still has to be there, though a variant's array inside it may be empty. Hillclimb's `state.json` (schema v2) models every test case as an `Example` with three required fields: `id`, a string; `prompt`, also a string; and `results`, a map from variant id to `RepResult[]`, where each `RepResult` records one run. Since `id` is typed as a string, write a numeric case number in quotes.

```json
{
  "id": "41",
  "prompt": "Summarize this changelog in two sentences.",
  "results": {
    "baseline": [{ "scores": { "concise": 1 } }],
    "v3": []
  }
}
```